The JSON Schema limitations of structured outputs govern Claude Mythos Preview and models at version 5.5 or lower too, with three differences:

* Most keywords outside JSON Schema, such as OpenAPI's `nullable`, are accepted. Later models return an error for them, so they shouldn't be relied on.
* Output can differ from an `enum` or `const` value in capitalization.
* The API accepts the root reference `"$ref": "#"` outside `$defs` and `definitions`, but Claude can't nest a value there, and the output holds an empty or invalid value with no error.